Threshold compaction and context editing, when the Claude API performs them server-side, are Tier 0 for preserved thinking: there is nothing to fix. Preserved thinking, on models including Opus 5.5+ and Claude Haiku 5.5, compares the conversation as the client sent it against the record in each `thinking` block's `signature`, and these two server features leave that compared prefix unchanged. Tail-kept compaction, background compaction and rolling truncation get a different rank. They are Tier 3, recurring breaks that cost reasoning on every conversation that reaches them.